**What should I check before shipping an advisor nudge to production?**

Measure when your executor first calls the advisor without any reminder. In the Claude API's advisor tool (beta), the executor model does the task and consults a stronger advisor model, and a nudge is a user message prompting that consult. Sent too soon, it can trigger a call before the executor has read the problem or gathered context, and that early call can displace a better-timed one. If your runs show the executor already calling reliably, typically from turn N, set `NUDGE_TURN` (the assistant turn your loop inserts the reminder before) greater than N. An executor that usually starts calling at turn 4 needs a value of 5 or more.